**`docker compose up -d` on an added MCP tunnel host**

`docker compose up -d` starts the tunnel stack on a Docker Compose host that you have added to a Claude Enterprise MCP tunnel.

```bash
docker compose up -d
```

After it runs, check the connection. Next, test the tunnel with a tool call and repeat until the `mcp-proxy` log on this particular host shows `request completed` with status `200` or `202`. Repetition may be needed because any connected tunnel client, on any install, can receive a given request.